**`SKILL.md` in the Claude Agent SDK**

A `SKILL.md` file defines one skill for Claude Agent SDK sessions. It sits in its own directory, such as `.claude/skills/security-check/SKILL.md`. The file opens with YAML frontmatter between two `---` lines, which holds fields such as `name` and `description`, and the Markdown below the frontmatter contains the instructions.

```markdown
---
name: security-check
description: Run a security vulnerability scan
---

Analyze the codebase for security vulnerabilities including:
- SQL injection risks
- XSS vulnerabilities
- Exposed credentials
- Insecure configurations
```

The `description` field determines when Claude invokes the skill.